**Questions and answers: data handling and reporting for `inference_geo`**

The `inference_geo` parameter is the per-request data residency control on Claude Platform. It selects US-only inference (`"us"`) or inference in any available geography (`"global"`).

**Is data residency compatible with zero data retention?**
Yes, it is eligible. The eligibility carries one qualification: restrictions apply to Covered Models.

**What about HIPAA?**
Data residency is also eligible for HIPAA readiness.

**Which endpoint do those two statuses cover?**
They apply to `/v1/messages` when it is used with `inference_geo`. That is the one endpoint named for the feature's data handling status.

**Does every Claude model accept the parameter?**
No. Only select models support it. On the Claude API they are Claude Haiku 5.5; Claude Sonnet 4.6, 5, 5.5 and 5.6; Claude Opus 4.6, 4.7, 4.8, 5, 5.5 and 5.6; Claude Fable 5, 5.1 and 5.2; and Claude Mythos 5, 5.1, 5.2 and Claude Mythos Preview. That list holds equally for the Messages API and for Claude Managed Agents. Older models that do not support `inference_geo` return a 400 error when a request includes it.

**How can a team see what each geography costs?**
Use the Usage and Cost Analytics API, which can track both usage and costs by inference geo. The split is useful because US-only inference on Claude 4.6 and later models is priced at 1.1x the standard rate, while global routing uses standard pricing.